# Decision Guide: Meeting ID or UUID in the Zoom REST API

Zoom identifies meetings in two ways, and the Zoom Plugin's API Architecture reference explains when each one applies.

A **Meeting ID** is a numeric identifier for the meeting. Recurring meetings can reuse it, and it expires 30 days after its last use. A **UUID** names one specific instance of a meeting. Each occurrence of a recurring meeting gets its own, and a UUID never expires.

**Question 1: What are you asking for?**

- For a scheduled meeting, use the Meeting ID.
- For a past meeting instance, use the UUID.
- For the recordings of a specific session, use the UUID.
- For a report on a specific occurrence, use the UUID.

**Question 2: If you chose the UUID, what does it look like?**

- A UUID that begins with `/` or contains `//` must be URL-encoded twice before it goes into a path such as `/v2/past_meetings/{uuid}`.
- Any other UUID is encoded once.

Take the reference's example, `/abcABC123==`. One pass yields `%2FabcABC123%3D%3D`, which is not enough for a UUID with a leading slash. The required second pass yields `%252FabcABC123%253D%253D`.

The reference's Python helper applies the rule with `quote` from `urllib.parse`, nesting the call for the double case:

```python
from urllib.parse import quote

def encode_uuid(uuid_str):
    if uuid_str.startswith('/') or '//' in uuid_str:
        return quote(quote(uuid_str, safe=''), safe='')
    return quote(uuid_str, safe='')

uuid = '/abcABC123=='
url = f'https://api.zoom.us/v2/past_meetings/{encode_uuid(uuid)}'
```

Its JavaScript counterpart does the same with `encodeURIComponent(encodeURIComponent(uuid))`.